An LLM gateway for Claude Code delivers four of its five benefits whichever upstream it forwards to. Credential management, usage tracking, cost controls, and audit logging all apply whether the upstream, meaning the service that receives the forwarded requests, is Anthropic's API or a cloud provider. Provider switching is the one exception. Changing providers without reconfiguring developer machines also depends on the gateway exposing a single Anthropic-format endpoint regardless of upstream.